Hooks serve as approval gates in the AI-native SDLC playbook, the Claude Academy course on bringing Claude into each stage of the software development lifecycle (SDLC). A hook holds an action until a person approves it, and a release is one example of such an action. The course, meant for organizations already using Claude Code, teaches learners to explain how this works.